Sofia likes a tidy repository. After a week of running parallel Claude Code sessions, each in an isolated copy of her project, she noticed that git listed a pile of untracked files in her main checkout that she had never created there.

Those files belong to her worktrees. A git worktree is a separate working directory with its own files and branch. When Sofia runs `claude --worktree` with a name, Claude Code by default creates the worktree under `.claude/worktrees/<name>/` at the repository root. Because that location sits inside her project folder, its contents can show up as untracked.

The fix is one line in `.gitignore`:

```
.claude/worktrees/
```

With that entry in place, worktree contents stop appearing as untracked files in the main checkout.